**Feature specification: an "Archive conversation" button backed by Claude Managed Agents**

*Scope.* A user of a research assistant clicks a button to archive the Claude Managed Agents session behind the conversation. Clicks often come the instant the agent's answer finishes. The backend is TypeScript and uses the SDK's beta sessions API.

*Requirement 1: never act on the idle event alone.* The SSE event stream emits `session.status_idle` slightly ahead of the status that a query returns. A `sessions.archive()` or `sessions.delete()` sent inside that gap fails intermittently with a 400 reading "cannot delete/archive while running." The backend therefore polls `sessions.retrieve()` until the status has left `running`.

*Requirement 2: bound the wait.* Ten attempts spaced 200 ms apart give the status 2 seconds to catch up.

```ts
let s
for (let i = 0; i < 10; i++) {
  s = await client.beta.sessions.retrieve(session.id)
  if (s.status !== 'running') break
  await new Promise(r => setTimeout(r, 200))
}
if (s?.status !== 'running') {
  await client.beta.sessions.archive(session.id)
}
```

The closing `if` is mandatory, because the `for` loop also ends when its attempts run out. A session that is still `running` at that point is left to settle or is escalated, and it is not archived.

*Requirement 3: deal with workflow runs first.* While a workflow run is open on the session (started and not yet ended), the poll above is not sufficient. An archive or a delete might return a 400 even though the status is `idle`. Success carries its own cost, since an archive that goes through ends the open run. Before making either call, the backend does one of two things: it asks the agent to stop its runs, or it waits until each run has ended.